The house style that Claude Opus 4.8 applies by default (warm cream backgrounds, serif display type, italic word-accents, a terracotta or amber accent) suits some briefs and clashes with others. Editorial, hospitality, and portfolio work reads well in it. It is a poor fit for dashboards, dev tools, fintech, healthcare, or enterprise apps, so compare your brief with both lists before accepting the default.